**Review Checklist for a Science Lesson's Output**

These checks apply to a science lesson produced with the `k12-lesson-plan-creation` skill from Anthropic's GitHub repository anthropics/k12-teacher-skills. They are drawn from the skill's science reference file, `references/science.md`.

**Was the content mapped into `lesson.json`?** The skill has Claude map science content to this material-source JSON file on reaching Step 5 (Output) in SKILL.md, and every path writes the mapping at step 5a. Beyond that, the mapping settles what the content is and which page carries it. Layout is never its concern.

**Do the shared lists match their schema?** The fields `shared.vocabulary`, `shared.misconceptions` and `shared.look_fors` take their structure from a different file, `references/lesson-json.md`, so that file is the one to check them against.

**Are the learning targets separated?** There should be three bullets, one for each dimension of three-dimensional science learning. Each label spells out the name in full: Science and Engineering Practice, Disciplinary Core Idea, Crosscutting Concept.

**Is the exit ticket in the right position?** This closing task is the final phase of the Lesson Sequence. Under its phase header, the plan pulls it in with this reference:

```
from_shared:exit_ticket
```

**Do student pages read plainly?** Their section headings should use plain inquiry language, with "What do you notice?" and "Investigation" as the skill's own examples. Claude is told to compose these headings directly in the document's sections.